The owner of a browser-based research assistant read about a benchmark where a smarter Claude tier finished tasks with far fewer tokens. She wants to copy that percentage into her own migration forecast.

The direction carries over and the size does not. In measured cost searches, smarter tiers spend fewer tokens per task, but how much fewer depends on the workload regime and on the pair of models compared. The economies measured so far are single-draw readings. In the cost-plausibility screen, which picks the tiers to include in a model × effort search, such evidence can keep a tier in the grid when it suggests the tier closes its price gap in her regime. She should avoid using it as a fixed multiplier and measure the real token use on her own eval.